Anthropic Human Review is incompatible with Enterprise Frontier Safeguards (beta), which requires it to be off. When it's on, a small, specialized team at Anthropic can review what automated safety monitoring finds, and it can stay on only for a workspace on Anthropic-managed storage. With it off, a finding can become a Safety Case for your own team. The people at Anthropic who handle that case can't read your Transcripts and see limited details, such as its ID, its category and any proposed action.